Daniel, a freelance developer, has written a script meant to run before Claude Code uses a tool. He wants to see how it responds to realistic input before he hands the plugin to his client.

His script is a hook, meaning an automation that executes in response to a Claude Code event. The hook-development skill in Anthropic's plugin-dev toolkit includes a utility for trying one out: `scripts/test-hook.sh` tests hooks with sample input before deployment.

In the skill's implementation workflow, this test has a fixed place. It comes after the configuration has been validated with `scripts/validate-hook-schema.sh hooks/hooks.json` and before the hooks are tried inside Claude Code with `claude --debug`. Daniel follows that order, so his script meets sample input before it runs in a live session.